**`.py` and `.sh` files from an MCP App**

`.py` and `.sh` are script types that Claude lets an MCP App save. An MCP App is an MCP server's interactive UI running inside Claude, and it exports files with `app.downloadFile` from `@modelcontextprotocol/ext-apps` 1.1.2 or later. For a file such as `file:///cleanup.py`, Claude shows the **Download file** dialog, and the file is saved once the user confirms. Scripts ending in `.js` or `.bat` get different treatment: those extensions are on Claude's blocked list, and Claude refuses them.